**`networkPolicy` values in a Claude Enterprise MCP tunnel on Kubernetes**

The `networkPolicy` values of a Claude Enterprise MCP tunnel on Kubernetes include the egress policy, which holds the rules for outbound connections. A change to the egress policy or to another `networkPolicy` value applies to the running pods immediately. If an egress rule is wrong, it cuts the connections of those pods before any rollout check takes place, so check the change before deploying it.